A real-estate CRM team tidied up old agents on Friday. On Monday a developer notices that two weekly lead-summary jobs have stopped, and the run history shows no failure that would explain it.

The jobs were scheduled deployments in Claude Managed Agents (beta), each tied to an agent that it starts on a cron schedule. Removing the agent takes the deployment with it, and the timing depends on how. Archiving the agent archives its deployment in the same operation. Deleting the agent works later: the next scheduled trigger detects that the agent is missing and archives the deployment then.

Neither path records a deployment run, the record normally written for each trigger attempt, so the history has no failed entry to find. Archiving a deployment is terminal, and the two jobs cannot be modified now. Lifecycle changes emit webhook events, so the team could have caught the archiving that way.